**Do I need a 5-series model for tool approvals?**

*We're pinned to Claude 4 models for now. A colleague says permission policies require upgrading. Which 4.x IDs work, if any?*

No upgrade is required if you're on one of six models. Permission policies in Claude Managed Agents (beta), which control which tool calls can run, support these 4-series model IDs:

- `claude-opus-4-8`
- `claude-opus-4-7`
- `claude-opus-4-6`
- `claude-opus-4-5-20251101`
- `claude-sonnet-4-6`
- `claude-haiku-4-5-20251001`

That's four Opus versions, one Sonnet version, and one Haiku version. Two of the IDs carry a date suffix, Opus 4.5 and Haiku 4.5, while the other four don't. Compare your pinned ID with the list, because Sonnet 4.6 is the only 4-series Sonnet on it and Haiku 4.5 the only 4-series Haiku.